`/employment-legal:investigation-summary` is the command that runs the `investigation-summary` skill in the Employment Counsel plugin of Anthropic's claude-for-legal repository. It takes two arguments in order: the matter name, then the audience for the summary of the privileged investigation memo. The audience is written as `hr`, `leadership` or `outside-counsel`.

```
/employment-legal:investigation-summary [matter name] hr
/employment-legal:investigation-summary [matter name] leadership
/employment-legal:investigation-summary [matter name] outside-counsel
```